**Q: I assumed Rakuten only picked up Claude as a coding tool for its engineers. Is that right, and why did they go with Anthropic?**

Coding was only one of three uses. According to Anthropic's July 2026 article on Rakuten, the company had used Claude since March 2025 to speed up software development with Claude Code, to stand up agents across its business functions, and to power AI features for millions of customers. On the choice of vendor, Yusuke Kaji, Rakuten's General Manager of AI for Business, said Rakuten chose to partner with Anthropic for its enterprise focus, leadership, and product taste.